Setting one default for an agent's toolset while adjusting individual tools takes a single hash in Claude Managed Agents with the Ruby SDK (beta namespace). Toolset-wide defaults go under `default_config`, and settings for a particular tool go under `configs`, keyed by that tool's `name`. The example applies the `auto` permission policy and disables both web tools. The hash sits in the agent's `tools` array with the type `agent_toolset_20260401`.

```ruby
agent = client.beta.agents.create(
  name: "Coding Assistant",
  model: :"claude-opus-5-6",
  system_: "You are a helpful coding assistant.",
  tools: [{
    type: "agent_toolset_20260401",
    default_config: {permission_policy: {type: "auto"}},
    configs: [
      {name: "web_fetch", enabled: false},
      {name: "web_search", enabled: false}
    ]
  }]
)
```